**`source.type` and the fields that go with it**

`source.type` tells the Claude API how an image block delivers its picture, and each value brings its own companion fields. `"base64"` means inline data and is accompanied by `media_type` and `data`. `"url"` means a hosted image and is accompanied by `url`. The outer `type` of the block is `"image"` in both cases. In Python:

```python
import base64

with open("image.png", "rb") as f:
    image_data = base64.standard_b64encode(f.read()).decode("utf-8")

inline = {"type": "image",
          "source": {"type": "base64", "media_type": "image/png", "data": image_data}}

hosted = {"type": "image",
          "source": {"type": "url", "url": "https://example.com/image.png"}}
```